Because the server, the database and the sandboxes all sit in the company's data center, a developer on a warehouse-inventory agent assumes that the file contents read by the agent's tools stay there too. A colleague asks how the model could then see them.

Self-hosted Claude Managed Agents moves the service and the sandboxes to your infrastructure, while the model runs at Anthropic or at a provider that you choose. For each model call, the server sends the conversation so far to your inference provider, and that includes tool inputs and tool results. A stock report that a tool returns therefore leaves the network as part of the conversation.

The Claude API is the default destination. The alternatives are Amazon Bedrock, Claude Models on Google Cloud (Google managed), Microsoft Foundry, and your own model gateway.